Rotating OpenTelemetry headers can be produced for Claude Code by a command that you supply, and the setting for this is `otelHeadersHelper`. Keeping auto-updates from installing a release lower than a version you specify is handled by `minimumVersion`. Claude Code accepts each key in user, project, and local settings files as well as in the managed settings that an organization deploys.